A bundled MCP server often needs values that depend on the machine or the user: where the bundle was unpacked, what was typed during install, and where the home directory is. The MCPB manifest schema v0.4 supplies them through `${__dirname}` (absolute path of the unpacked bundle), `${user_config.<key>}` (the install-time value) and `${HOME}` (the home directory). An example is `"args": ["${__dirname}/server/index.js"]`. Inside the `server` block, only `mcp_config.args` and `mcp_config.env` accept these substitution variables, so `command` and `entry_point` do not.